**Q: Python, Claude Agent SDK. Need a hook that refuses anything under `/etc`. Code?**

Write an async callback that reads `file_path` from the tool's input and denies the call when the path starts with `/etc`:

```python
async def block_etc_writes(input_data, tool_use_id, context):
    file_path = input_data["tool_input"].get("file_path", "")

    if file_path.startswith("/etc"):
        return {
            "systemMessage": "Remember: system directories like /etc are protected.",
            "hookSpecificOutput": {
                "hookEventName": input_data["hook_event_name"],
                "permissionDecision": "deny",
                "permissionDecisionReason": "Writing to /etc is not allowed",
            },
        }
    return {}
```

The user sees `systemMessage`, and the model gets `permissionDecisionReason`. The final `return {}` makes no decision, so normal permissions apply to other paths. Register the callback under `PreToolUse`, the event that fires before a tool call, in the `hooks` field of `ClaudeAgentOptions`.